**Bash command died partway through in Claude Code. I assumed it timed out, but the result mentions an output file. Why?**

If the result reads as follows, the cause was a failed file check:

```text
Command killed: its output file was replaced or could no longer be verified
```

Claude Code records each Bash command's output in a file under its temp directory, and it confirms that the path still leads to the file it created, with no symbolic link, extra hard link, or moved directory in the way. When that check fails while the command is still running, Claude Code stops the command and reports this line. It is the mid-run form of the `task output swap refused` error, and one recovery is restarting with `CLAUDE_CODE_TMPDIR` set to a fresh directory.